Hidden characters, as Update Bundle defines them for a Claude Tag Bundle's `instructions`, include control characters, directional formatting characters, and runs of invisible characters. Text that holds them returns `400`. Tabs, line feeds, and carriage returns aren't counted as hidden, so they can appear in the text. One exception exists: the API skips this check when the text is identical to the stored instructions. The Claude Tag API is in beta and serves Claude Enterprise organizations only.